Keeping an API key and a custom system prompt from one container run to the next takes a volume mount. The flag `-v $HOME/.anthropic:/home/computeruse/.anthropic`, added to `docker run`, connects a folder on the host to the place where such settings are written. That place is `~/.anthropic/`, the settings directory of the Anthropic Computer Use Demo, the Docker-based computer use reference in the anthropics/claude-quickstarts repository.